# Runbook: pulling a faulty organization-owned plugin from members

Use this when a plugin in a Claude Enterprise organization misbehaves. It relies on the Plugins API (unavailable to Claude Console organizations and with HIPAA readiness enabled) and an Enterprise Admin API key with `read:plugins` and `write:plugins`.

**Stage 1: serve an earlier version.** Send `POST /v1/organizations/plugins/{plugin_id}` with `{"served_version_id": "pluginver_..."}`.

- A bare `409`, with no `error_code`, signals that an upload or another served-version change holds the plugin. Wait briefly and resend.
- `409 skill_name_taken` affects plugins in the library marketplace: the older version contains a skill whose name an organization skill has since taken. Try a different version, upload one that renames the skill, or remove the organization skill in claude.ai.
- A `5xx` leaves the outcome unknown. The request can be repeated safely, so back off and retry up to a limit you set. A `503` is usually short-lived, for instance when a scan result is unavailable; if it lasts, choose another version or contact support. Before stopping, confirm the state, shown here in Python:

```python
plugin = client.organization.plugins.retrieve("plugin_01Hq3vX8kZcN2mB7pR4tY9wL")
print(plugin.served_version_id)
```

**Stage 2: if no version is acceptable, withhold the plugin reversibly.** Installation settings decide who can use it. Set the organization-wide one to `not_available`. Then read `GET /v1/organizations/plugins/{plugin_id}/installation_settings` and remove each group setting or switch it to `not_available`, since a group setting overrides the organization-wide value for its members. Make one write at a time, never concurrently.

**Limit.** These settings do not keep a plugin already in a Claude Tag Bundle from loading there.

**Recovery.** If the plugin previously inherited its marketplace's default, stage 2 gave it a setting of its own. Removing that organization-wide setting puts it back on the default.